**I figured that changing the host the Anthropic Python SDK talks to means writing my own HTTP client. Is that so?**

A custom HTTP client isn't required for that. The server address has its own setting: give `Anthropic(...)` a `base_url` argument, or set the `ANTHROPIC_BASE_URL` environment variable.

```python
from anthropic import Anthropic

client = Anthropic(base_url="http://my.test.server.example.com:8083")
```

Should you also want a customized HTTP layer, for a proxy say, both arguments fit in one constructor call:

```python
from anthropic import Anthropic, DefaultHttpxClient

client = Anthropic(
    base_url="http://my.test.server.example.com:8083",
    http_client=DefaultHttpxClient(proxy="http://my.test.proxy.example.com"),
)
```

`DefaultHttpxClient` retains the SDK's default timeouts and connection limits, which is why it is used here in place of a raw `httpx2.Client`. A client from the `httpx` package must never be passed.